A regulatory affairs specialist at a device startup is planning a study that compares an implant with medication. Patients and surgeons will plainly know who got which, and she expects reviewers to ask about it. Such a study is open-label, meaning treatment is not concealed, and Anthropic's clinical-trial-protocol skill (anthropics/healthcare repository) tells Claude to justify that design in protocol Section 6.4. The reasons it offers are an objective endpoint not susceptible to bias, blinding not being feasible, and regulatory precedent for the indication. Its example of infeasible blinding is device vs medical therapy, which matches her study. Claude also describes bias mitigation through blinded outcome assessment and blinded data analysis. The resulting protocol is preliminary, and the skill notes that it does not substitute for FDA Pre-Submission meetings.